A subagent runs as a nested loop beneath a Claude API parent agent and takes on one self-contained, bulky step. Its heavy tool results stay inside that loop, which can optionally use a cheaper model, and the parent receives a single line back. Two limits apply. The subagent begins with a fresh prefix and shares no prompt cache with the parent, and delegation should be skipped when the deciding model needs the intermediate context to judge well.